Keycloak users for the agents of a self-hosted Claude Managed Agents deployment are created in two phases. The administrator begins with the existing agents and subagents, using the IDs and scopes that the deployment's operator provides. Users for new agents are added after the operator has set up their server. Before that point, the deployment can refuse to save an agent that names the MCP server.